Going through a project log from mid-2024, a new hire at a retail company finds that the team replaced Claude Instant 1.2 with Claude 3 Haiku just as it began handling photos of products. She wants to know what motivated the switch.

The Claude documentation used in the Claude Cookbook guide "Retrieval augmented generation" (July 2, 2024) compared these two models. Claude 3 Haiku had vision capabilities, meaning it could work with images, and this was listed among its differences from Claude Instant 1.2. Claude 3 Haiku was also faster, more performant, more intelligent and more up to date than Claude Instant 1.2.

Vision accounts for the timing around product photos, and the gains in speed and intelligence favored the same choice for text work. The comparison covers only those two models as described in July 2024 and says nothing about later Claude models.